A message surprises Camille, a platform engineer at an online bookshop. Her team moved its MCP server to a new login provider, and when she cleared an old test login, she was told it had been cleared but not revoked. She is ready to file a bug.

The MCP Inspector can produce this result by design. It revokes a grant only where the revocation endpoint can be shown to belong to the issuer, the authorization server that minted the grant. A token bound to a different issuer is cleared without being revoked, and the Inspector reports that outcome. The alternative would be sending the token to a server that never issued it, which the Inspector does not do.

For Camille, the report means the stored token is gone from the Inspector, while the Inspector did not cancel it at the old provider.